**How to bring External Storage into service with the Anthropic Terraform provider**

External Storage (`anthropic_beta_external_storage` in the Anthropic Terraform provider, which is in public beta) is a bucket in your organization's own cloud account that receives inference data from Anthropic. The order of the steps below matters, because Anthropic checks the bucket during the create.

1. **Prepare the bucket and grant access.** A create also activates the storage, and activation is the moment when Anthropic checks the bucket. Both the bucket and Anthropic's access to it need to be set up beforehand.

2. **Allow time on Google Cloud.** After you grant access to a Google Cloud Storage bucket, it takes 10 minutes for that access to work.

3. **Run the apply and read the result.** Should one of the checks fail, the apply fails and lists the checks that did not pass. The next apply replaces the storage.

4. **Attach the storage to a workspace.** Set `inference_data_privacy` on `anthropic_beta_workspace`. This attachment is how the storage is used, and Anthropic writes inference data to the bucket from every workspace attached to it.

Importing follows a different path. Terraform doesn't activate storage that it imports, so the activation described in step 1 happens for storage that Terraform creates and does not happen for storage that Terraform imports.